**Q: Is it true that an admin can only raise someone's Claude Enterprise spend limit after that person files a request?**

No. An increase request is just one route. When your monitoring shows a member approaching their cap, you have three ways to act before they're blocked:

1. Raise the cap directly with `POST /v1/organizations/spend_limits`, which sets a per-user override.
2. Approve their pending increase request, if one exists, supplying the new cap.
3. Contact the member.

The first two go through the Spend Limits API and need an Enterprise Admin API key with `write:spend_limits`. The direct raise in the Python SDK, with the amount in minor units such as cents:

```python
import anthropic

client = anthropic.Anthropic()

spend_limit = client.beta.organization.spend_limits.set(
    scope={"type": "user", "user_id": "user_01AbCdEfGh"}, amount="75000"
)
```